An operations lead at a bike-share service wrote a SQL query counting rides per station, and the totals look higher than he expected. He isn't preparing a report, so he wonders whether a review tool would even apply to a single query.

It would. The validate-data skill in Anthropic's Data Analyst plugin names four occasions for its use, and verifying that a SQL query's results look right is one of them. The other three are reviewing an analysis before a stakeholder presentation, spot-checking calculations and aggregation logic, and assessing whether conclusions are actually supported by the data.

He can pass the query and its results to `/validate-data`. His case also touches the spot-checking use, since rides per station is an aggregation. If he later builds slides arguing for new stations, the same skill applies before he presents them.